Dariela looks after monitoring for a logistics company. Her team runs Claude Code cloud sessions on its own machines, and she wants numbers from the process that starts new workers, but she can't find a separate port for them.

That process is the orchestrator of a Claude Code self-hosted environment, a feature in public beta on Team and Enterprise plans. It starts runners, the processes that execute sessions, as sessions queue. It has no separate metrics port: it serves Prometheus metrics at `GET /metrics` on the same port as `/healthz`. Both the runner and the orchestrator use their `--health-port` for this, which defaults to 8080.

Orchestrator series begin with `claude_code_self_hosted_orchestrator_`. One of them always has the value `1` and carries identifying labels:

```
claude_code_self_hosted_orchestrator_info{version,pool_id,orchestrator_uuid,hostname}
```

The `pool_id` label names the environment, in the form `ccpool_...`.